# Auto mode in Claude Desktop managed configuration: the December 2026 changes

Administrators configure Claude Desktop through managed keys, deployed either by MDM (plist or registry) or as JSON in a local file or bootstrap remote configuration. Two releases in December 2026 changed who decides on an action: the user, Auto mode's safety check, or the organization's provider.

**Where work starts.** With v19.56994.1 (2026-12-22), setting `autoModeEnabled` to `true` gained a further effect. New scheduled tasks, and projects that have a main chat, began to start in Auto mode.

**Write tools.** Five days earlier, v19.39161.1 (2026-12-17) had changed `managedMcpServers`. In a task running in Auto mode, the safety check took over from the approval card for most write tools of built-in servers. The exception was any tool that `toolPolicy` sets to `ask`, which kept asking.

**Reads outside the session's folders.** Version 19.39161.1 also changed `blockReadsOutsideWorkingDirectories`. In Auto mode on Anthropic's API, Claude Code stopped asking about shell commands that may read outside the session's folders, and Auto mode's safety check decided instead.

**Manual mode.** The December 17 release reached organizations that had turned Auto mode off as well. Even with `autoModeEnabled` at `false`, the provider began checking the Claude tab's shell commands in Manual mode on these platforms too:

- Amazon Bedrock, except Sonnet 4.5, Opus 4.1, and older models
- Vertex AI
- Foundry
- Claude Platform on AWS
- Claude Models on Google Cloud (Anthropic managed)

A value of `false` therefore does not mean that shell commands from the Claude tab go unchecked by the provider on those platforms.